**How to look for a property with idealista and Claude**

The property service idealista can be connected to Claude through its page in the Claude marketplace (claude.com/marketplace/plugins/idealista). The integration is meant for people who want to find a property to buy or to rent. A search goes through three steps.

1. **Connect idealista.** Open the marketplace page and use its "Add to Claude" link.

2. **Describe what you want.** You can speak the request or type it, since the idealista listing invites questions by voice or text. It suggests three requests to try:
   - "show me flats with a lift in the Malasaña area of Madrid for under €1,000 a month"
   - "find a motorcycle garage in Lisbon"
   - "any rooms with a private bathroom and terrace in Florence?"

   The first suggestion combines a property type, a feature, a neighbourhood and a monthly price limit in one sentence. The second names only a kind of space and a city. The third is phrased as a question and asks for two features, a private bathroom and a terrace.

3. **Refine the search.** A first request need not be the last. Tell Claude your specific requirements, and the search can be refined around them in the same conversational way.